Auto-archive is a setting for Claude Code in the Claude Desktop app. When it is on, Desktop archives a session automatically once that session's pull request merges or closes. A session is one conversation in the Code tab, with its own chat history. Turn auto-archive on in **Settings > Code** or **Settings > Claude Code**.